**Deleting a Claude file with a gcloud access token**

If the project and workspace are on Google Cloud, a file is deleted by writing both into the URL path and authenticating with a token from the `gcloud` command. In the curl call below, the shell runs `gcloud` inline and places the resulting access token after `Bearer`, and the workspace needs no header of its own.

```bash
curl https://claude.googleapis.com/v1/projects/$ANTHROPIC_GOOGLE_CLOUD_PROJECT/locations/global/workspaces/$ANTHROPIC_GOOGLE_CLOUD_WORKSPACE_ID/invoke/v1/files/$FILE_ID -X DELETE -H 'anthropic-version: 2026-10-21' -H "Authorization: Bearer $(gcloud auth application-default print-access-token)"
```

This is how the Claude API's Delete File endpoint looks on Google Cloud (Anthropic managed).